**Q: Who checks a last-minute critical fix to the MCP spec before it merges, and how would an SDK maintainer like me hear about it?**

For a critical fix to the Model Context Protocol specification after hard freeze (1 month before release), maintainers of the affected implementations review the change, and the relevant regression and conformance checks are run. If the change alters observable protocol behavior, the conformance tests are updated as well.

The pull request is merged after both approval and validation. The primary release manager then records the vote, the decision, and the validation results, and notifies the affected SDK maintainers, so you are told if your SDK is affected. The same person updates the SDK readiness summary and the release notes.